After swapping an encryption key on Friday, a site reliability engineer named Olek wants to confirm on Monday that the `us` region of his Google Cloud project really moved to the new key, and he has lost his note of the old one.

The Claude Compliance API activity feed, `GET /v1/compliance/activities`, gives him both keys. Updates to a project's Google-managed data controls appear as `platform_google_managed_project_data_controls_updated` activities. In the `updates` array, an entry whose `type` is `"cmek_external_key_id"` means that the customer-managed encryption key configured for the region changed.

For that entry type, `previous_value` is the ID of the old External Key and `current_value` is the ID of the new External Key. Olek finds the activity with his `gcp_project_number`, picks the entry where `region` is `us`, and reads the two IDs. If the region had no key earlier, `previous_value` is absent.